**Budgeting skills for a multi-agent design**

Splitting a large skill library among specialist agents does not raise how many skills can be in play, if those agents belong to one Claude Managed Agents (beta) session. When sizing such a design, tally the skills (reusable packages of workflows, context and best practices) a single time over all the agents together. The figure to compare against is the session limit, which allows at most 500.